**`updated_at` as a sort order for remote sessions**

`updated_at` on the Claude Compliance API's remote session list (Claude Enterprise) is the time of a session's latest transcript activity. Sorting with `order_by=updated_at` plus `updated_at.gte` or `updated_at.gt` returns sessions active since that time, least recently active first, possibly including some last active slightly earlier. List everything once in the default order, then use this poll to keep an export current.

```bash
curl --fail-with-body -sS -G \
  "https://api.anthropic.com/v1/compliance/apps/sessions/remote" \
  -H "x-api-key: $ANTHROPIC_COMPLIANCE_ACCESS_KEY" \
  -H "anthropic-version: 2026-10-21" \
  --data-urlencode "order_by=updated_at" \
  --data-urlencode "updated_at.gte=2026-12-03T08:00:00Z" \
  --data-urlencode "limit=500"
```